`mcp_authentication_failed_error`, when it appears in the Sentry autofix quickstart after fixes that used to work, means the OAuth refresh failed. The grant was revoked, or the Sentry session behind it lapsed. The first command below shows which step is failing for the credential in the Claude Managed Agents vault, and the second signs in again and fixes the problem:

```bash
ant beta:vaults:credentials mcp-oauth-validate
npm run sentry-login
```